**Giving Claude guidance it reads every session in a channel**

Repeating a channel's purpose, conventions and preferred tone in each Slack thread is unnecessary with Claude Tag. You can write that guidance once, along with things Claude should do or stay away from in the channel, and each new session there starts by having it available to read. The place for this text is the **Channel instructions** field, found on the channel's Configure page on claude.ai, which an admin can make read-only for members.